Clicking on one's own name in the bottom left corner of Claude.ai was, in October 2024, the way to manage all feature previews. Anthropic gave this direction while explaining how to get started with a newly launched preview, which users could switch on after logging into Claude.ai. That preview was the analysis tool, the feature that enabled Claude to write and run JavaScript code.